**A slash command's history as a timeline: the sample changelog in plugin-dev's command-development skill**

The command-development skill, part of the plugin-dev plugin in anthropics/claude-plugins-official, teaches how to write Claude Code slash commands, which are Markdown files with optional YAML frontmatter. Its `documentation-patterns.md` reference keeps a command's version history in an HTML comment inside the command file. That comment carries VERSION, LAST UPDATED, AUTHOR, a dated CHANGELOG, MIGRATION NOTES, DEPRECATION WARNINGS and KNOWN ISSUES. The illustrative history runs as follows.

- **v1.0.0 (2024-12-01):** The command has its initial stable release.
- **v1.5.0 (2024-12-15):** A `--verbose` flag is added and performance improves by 50%.
- **v2.0.0 (2025-01-01):** Two entries carry the prefix "BREAKING:", one for a changed argument order and one for the removal of `--old-flag`. The migration notes put the old and new invocations together and name the replacement flag:

```
MIGRATION NOTES:
  From v1.x to v2.0:
    Old: /command arg1 arg2 --old-flag
    New: /command arg2 arg1

  The --old-flag is removed. Use --new-flag instead.
```

- **v2.1.0 (2025-01-15):** YAML configuration support arrives. The deprecation warning says that `--legacy-mode` is deprecated as of this version and that `--modern-mode` should be used instead.
- **v2.2.0 (planned):** Known issue #456, special characters in Windows, has a fix planned here. Issue #123, slow performance with large files, is listed with a workaround instead, the `--stream` flag.
- **v3.0.0 (estimated 2025-06-01):** The warning gives this as the version in which `--legacy-mode` will be removed.

This record applies several of the skill's maintenance recommendations: version everything to track what changed when, deprecate gracefully by warning before a feature is removed, and provide migration guides that help users upgrade. The skill adds two more: archive old docs so earlier versions stay accessible, and review regularly so the docs match reality.